**Adding provider-specific parameters to Claude apps gateway sign-in**

Google refresh tokens call for `access_type: offline`, some Microsoft Entra tenants for `domain_hint`, and step-up flows for `acr_values`. Each is a query parameter on the OpenID Connect authorization request, and the Claude apps gateway passes along such parameters unchanged when they are placed under `oidc.extra_auth_params` in `gateway.yaml`. Eight items stay under the gateway's own control and cannot be replaced this way: `client_id`, `response_mode`, `response_type`, `scope`, PKCE, `redirect_uri`, `nonce` and `state`.